A school district's IT developer and a transport coordinator disagree about a bus-routing agent. He points out that the route file was small enough for the server to keep in full. She points out that the agent's summary skipped several stops. Both observations can be true.

Their agent runs on self-hosted Claude Managed Agents and fetches routes from a Model Context Protocol (MCP) server, which provides tools for working in other systems. For an MCP tool result, storing and reading are separate matters. The self-hosted server stores up to 8 MiB, while long results are shortened and the model might read only part of them. A stored result therefore isn't proof that the model saw all of it.

Lowering `mcp.max_result_bytes` in the MCP server settings makes the server store less. To cover every stop, the developer can have the tool return shorter results, such as one school's routes per call.